**Q: I keep seeing the name Crunched in finance circles. What is it, and who is it meant for?**

Crunched is an AI Excel analyst built on Claude. Its users are Excel power users at management consulting, investment banking, private equity and investment firms. Anthropic's case study on the company describes it as purpose-built for the top 1% of Excel power users, the people for whom a model is either the main deliverable or the backbone of every presentation. That focus separates it from generalist AI tools, which are increasingly adding spreadsheet capabilities. Crunched combines Claude's foundation with its own proprietary solutions and tailors the product to each firm's modeling and data integration needs.